**Keeping git inside an isolated session's own worktree**

Git commands from a worktree-isolated Claude Code session have to stay in that session's own worktree. A Bash or Monitor command that aims git at the main checkout, or at some other worktree inside the main checkout, breaks that rule and is refused. Claude is told to run the equivalent command in its own worktree without the outside path, which leaves nothing for the user to fix. You can spot this refusal by the words `runs git outside it`.